An administrator reviewing a team's Claude Code config notices that one header picks up its value from the environment while another always arrives blank. Both use the same `${VAR}` syntax.

The variable's name makes the difference. For a remote MCP (Model Context Protocol) server, Claude Code reads certain credential variables as empty in `url` and `headers`, so that a project's `.mcp.json` or a plugin can't send them out. They fall into three groups:

- Claude Code's own credentials, such as `ANTHROPIC_API_KEY` and `ANTHROPIC_AUTH_TOKEN`
- Cloud provider credentials, such as `AWS_BEARER_TOKEN_BEDROCK`
- Other credentials in the environment, such as `HTTPS_PROXY` and `NPM_TOKEN`

These names are examples of each group. A name outside the set, such as `API_KEY`, expands as written. To pass a covered credential on purpose, the administrator copies it into a variable with a name of their own and references that.